A new estimating supervisor notices that every intake record reaches her marked as unfinished, even when the job is an obvious fit. She suspects a fault and asks who is meant to sign these off.

This is intended behavior in the customer-inquiry-intake skill of the Claude for Manufacturing plugin. The intake form leaves the skill with the same state every time:

```
bid_decision_state: draft
```

Only an estimator moves that field to `confirmed` or `declined`, and the form records who did so and when. Claude is told never to emit a state other than `draft`.

The skill explains that the gate belongs to the estimator. A form that arrived at `quote-build`, the downstream costing skill, already marked confirmed by the skill that wrote it would not be a gate at all.